**Must I set up a vector database just to try semantic search with Voyage AI on a few sentences?**

For a small corpus, Python with `voyageai` and NumPy is enough. Embed the documents, embed the query, score them, and take the best match:

```python
import numpy as np
import voyageai

vo = voyageai.Client()

documents = [
    "Glaciers form from compacted snow.",
    "The team offsite is planned for March.",
    "Espresso is brewed under pressure.",
]
query = "When is the offsite?"

doc_embds = vo.embed(documents, model="voyage-4", input_type="document").embeddings
query_embd = vo.embed([query], model="voyage-4", input_type="query").embeddings[0]

similarities = np.dot(doc_embds, query_embd)
print(documents[np.argmax(similarities)])
```

The query is wrapped in a list, and `[0]` pulls out its single vector. `np.argmax` gives the position of the highest score, which is the nearest neighbor. A dot product serves as the score because Voyage AI embeddings are normalized to length 1.